**Deciding which columns can be required**

Aisha is a data engineer loading her organization's Anthropic activity history into a warehouse. For records about newly created sign-in permissions for outside systems, she must decide which columns may be empty.

Those records are `platform_federation_rule_created` activities from the Claude API's compliance activities feed (`GET /v1/compliance/activities`). Each logs the creation of an OIDC federation rule, which lets tokens from a federation issuer (an external identity provider) authenticate. Six fields are non-optional:

- `actor`
- `applies_to_all_workspaces`, a boolean
- `federation_issuer_id`, the issuer the rule trusts
- `federation_rule_id`, such as "fdrl_..."
- `oauth_scope`
- `target_type`, what the rule authenticates as

`target_type` is typically "service_account", "user" or "oauth_app", and an unrecognized kind is recorded verbatim. Aisha should store it as free text rather than a three-value enumeration. Other fields, including `id` and `created_at`, are optional and need columns that accept missing values.